A museum educator tested two versions of a skill that drafts exhibit labels, and one lost. The last reviewer she asked told her only that her wording was muddled, which left her with nothing to edit.

The Post-hoc Analyzer in the skill-creator plugin, which explains why one skill won a blind comparison, carries guidelines against feedback of that kind. It tells Claude to be specific by quoting from the skills and the execution transcripts instead of just saying "instructions were unclear". It also tells Claude to be actionable, offering concrete changes and not vague advice. A suggestion in its sample output reads: "Replace 'process the document appropriately' with explicit steps: 1) Extract text, 2) Identify sections, 3) Format per template".

The target is the losing skill itself. The guidelines state that the goal is to improve that skill, not to critique the agent that ran it.